The `cold-start-interview` skill of Anthropic's ip-legal plugin includes a review step just before it writes the practice profile, the configuration that the plugin's other skills read. Claude is told to go back over the interview and list every question that was skipped or answered with a placeholder, paying particular attention to the enforcement posture, the approval matrix and the portfolio list. It then asks whether the user wants to fill any of them now or leave them as placeholders, and waits. The skill forbids writing a profile with silent gaps.